Yesterday the Terraform plan for a farm-sensor analytics service ran cleanly. Today it halts with an error before planning anything. The only change: Amara ran `ant auth login --profile research` to reach a second Claude API organization.

Her default block for Anthropic's Terraform provider sets no `profile`:

```hcl
provider "anthropic" {
  organization_id = var.organization_id
}
```

Such a block uses whatever the environment provides. Each login makes its profile the active one, so this block now uses the research profile too, unless an environment variable comes earlier in the credential lookup order. The research profile belongs to a different organization than the block's `organization_id`, and the provider stops with an error ahead of any plan or apply.

Amara restores her usual profile:

```bash
ant profile activate default
```